A research organization notices that its biology requests to Claude Opus 5.6 on the Claude API keep ending with `stop_reason: "refusal"`. Reading `stop_details.category` on those responses shows `bio`, the category that the model's safety classifiers use for biology research. If the refusals affect the organization's life sciences work, the next step is an application to the Life Sciences Verification Program.